The `/pre-meeting` skill in Anthropic's Claude for Financial Advisors plugin does not let an advisor's word settle whether a system is connected. If the advisor says one system isn't connected, or that none is, Claude is still instructed to look for each data source's tools, in its tool list or through `ToolSearch`, before naming any of them as not connected. The skill's stated reason is that advisors have usually forgotten what they connected during onboarding. When Claude does report a missing system, it words this as what it found, not as what it was told.